Searching for a contact and matching a contact are each represented by two names in Zoom Smart Embed, one emitted event and one command message. For search, the names are `zp-contact-search-event` and `zp-contact-search-response`. For matching, they are `zp-contact-match-event` and `zp-contact-match-response`. The events and the commands appear in separate lists of the Smart Embed Event Contract, which the Zoom plugin for Claude includes in its phone skill.